**Post-incident review: the refund approval that didn't pause the agent**

*Summary.* A support agent built on Claude Managed Agents asked a staff member to approve a refund. While the approval sat unanswered, the agent went on updating the customer's ticket. The team's process requires that nothing moves until the reviewer has decided.

*Cause.* A recent change had added `async_tools={"type": "enabled"}` to the call that creates sessions. Async tools let an agent carry on with its work, and reply to messages, while its tool calls are still running. An agent without them does nothing else until every call has a result. The old workflow depended on that full stop. Once async tools are on, a pending approval blocks only the call it belongs to, so the agent was free to continue.

*Contributing factor.* The client had been in production long before the change. Async tools alter how a client has to answer tool calls, which is why they suit new sessions and deployments and should stay off for a client that already exists. Nobody had read "Update an existing client" in the async tools docs before shipping.

*Attempted fix.* The on-call engineer looked for a way to switch the feature off on the open sessions. There is none: `async_tools` is fixed at creation, and no session update adds or removes it. The affected conversations were restarted in new sessions:

```python
session = client.beta.sessions.create(
    agent=AGENT_ID,
    environment_id=ENVIRONMENT_ID,
)
```

*Actions.*

1. Keep async tools off for the refund agent, because all of its work must halt while a person decides.
2. For other agents, record in the change request that async tools can add runtime and token cost.
3. Update the client's call handling before proposing the feature again.